**`tool_result` blocks: one per call, all in one message**

A `tool_result` block carries a tool's output back to Claude. An agent loop on the Claude API builds one for every `tool_use` block in the response, copies the call's `id` into `tool_use_id`, and sends the set as a single user message. This Python SDK version looks IDs up in a `RECORDS` dictionary:

```python
results: list[ToolResultBlockParam] = [
    {
        "type": "tool_result",
        "tool_use_id": block.id,
        "content": RECORDS.get(str(block.input["id"]), "Not found"),
    }
    for block in response.content
    if block.type == "tool_use"
]
messages.append({"role": "user", "content": results})
```

An unknown ID yields the content `"Not found"`.